# Worked Example: Recommending a Severity Level

This hypothetical case follows the instructions that the `incident-investigate` skill of the claude-tag-oncall plugin gives Claude for reasoning about severity. Suppose a shop's checkout is failing for customers in one region, and the service has dropped to its last healthy replica.

**Describing the impact.** The skill's checklists sort breadth into everyone, a region or cohort, one customer, internal only, and nobody yet. This incident falls under "a region or cohort". The checklists ask for the lived experience before the number, so the statement opens with customers in that region who "can't check out" and only then gives the share affected.

**Weighing workaround against margin.** If those customers can retry or use another path, or a temporary mitigation is holding, urgency goes down. Being on the last replica pushes it up. The checklists count the last replica, zone or provider as raising urgency even when no failures have appeared, so it would matter here even with checkout working.

**Writing the estimate.** The skill asks for severity as a guess in the organization's own terms, paired with the single fact that would move it up or down. Here that fact might be the loss of the remaining replica. No percentage and no confidence scale is attached to the guess.

**Handing it over.** The result is a recommendation. Claude may propose the level or a change to it, but a human declares it. That person is whoever the team's oncall memory, the notes on the team's oncall practices that Claude Tag reuses across channels, says does so.